**One server for sign-in and for agents**

Reusing the single sign-on authorization server of a self-hosted Claude Managed Agents deployment to answer workload authorization grants adds a step for its administrator. A token issued for an agent goes to an MCP server, and with the wrong audience it would let that server call the deployment's API. The values to look up, and to exclude from every agent's token, are the `audiences` in the deployment's `auth.issuers` entry.